**Decision Guide: Which Samsara MCP Capability Fits Your Question?**

Samsara MCP is a Claude marketplace plugin that connects Claude to a Samsara account. This guide matches kinds of fleet questions to the capabilities its listing describes.

**Is the question about a particular asset or person?** Use a lookup. Claude can look up vehicles, trailers, drivers and equipment through the plugin, with trips, utilization, engine data and fault codes among the details covered. A question about a vehicle's fault codes belongs here.

**Does it concern work in motion?** Turn to the dispatch capabilities. Users can follow dispatch and routes, nearby assets, travel time and shipments, along with detention and dwell. Asking which assets are nearby falls in this group.

**Is the subject safety, hours of service or inspections?** The plugin lets users review safety events, scores and trends. It also covers hours of service status and logs, as well as driver vehicle inspection reports (DVIRs).

**Would a written reply from Samsara's own assistant suit you?** Put the question to the Samsara Assistant. Through the plugin, you ask it in plain language and it gives you a written answer.

The plugin's tool list has five entries: `describe_query`, `read_reference_card`, `report_agent_experience`, `run_query` and `samsara_assistant`. The marketplace listing names these tools without describing each one individually.